Priya keeps her team's release-notes procedure in a Claude Code skill, a `SKILL.md` file of instructions, inside a folder called `rel-notes-v2`. The `/` menu shows that awkward folder name, and Claude rarely picks the skill up when she asks for a changelog.

Two frontmatter fields fix this. The optional `name` field sets the command name shown in the `/` menu and defaults to the skill's directory name. The `description` field says what the skill does and when to use it, and Claude reads it to decide when to apply the skill. It is the only recommended field; none is required. Priya had omitted it, so Claude Code was using the first non-empty line of her markdown content instead.

```yaml
---
name: release-notes
description: Write release notes or a changelog from recent changes
---
```